A new quarter has begun, and Marco, who maintains his team's claims tooling, wonders whether last quarter's billing rules are still the ones being cited.

In the fraud-detection skill of Anthropic's anthropics/healthcare repository, detectors cite against `data-cache/reference/<quarter>/reference.duckdb`. It is seeded only on the first run or for a new quarter, and skipped if already present. If it is missing, these commands fetch about 34 sources:

```bash
node "${CLAUDE_PLUGIN_ROOT}/skills/fraud-detection/scripts/fetch-reference.js" 2026q3
node "${CLAUDE_PLUGIN_ROOT}/skills/fraud-detection/scripts/fetch-enrichment.js"
```

Here `2026q3` is the example quarter. Policy PDFs such as the NCCI manual and MLN articles land as `reference/<q>/policy/*.txt` so they can be searched with grep, and everything keyed lands in `reference.duckdb`. If a fetch fails or a table is missing, Marco turns to `REFERENCE-DATA.md` for source URLs and recovery.